**Router matches on `type == "user_profile.program_status_updated"`. Never hits. Why?**

You're likely comparing the outer `type`, which is simply `"event"`. The name of this Enterprise Frontier Safeguards (EFS) webhook event on Claude Platform sits one level down, in `data.type`. Here is an example payload:

```json
{
  "type": "event",
  "id": "whe_8c1d3e7a2f9b4d6e0a5c7f1b3d9e2a4c",
  "created_at": "2026-11-20T17:02:41Z",
  "data": {
    "type": "user_profile.program_status_updated",
    "user_profile_id": "uprof_011CZkZCu8hGbp5mYRQgUmz9",
    "id": "uprof_011CZkZCu8hGbp5mYRQgUmz9",
    "organization_id": "org_011CZkZBj9RsYd3wNcHvKq6t"
  }
}
```

Switch on `data.type` instead. The `data` object also has `user_profile_id`, which names the customer's user profile, plus `id` and `organization_id`. The payload has no EFS status; the event only says that the customer's status might have changed, so read `programs.efs` from `GET /v1/user_profiles/{id}`.